**What kind of company is the AI-native SDLC playbook written for? And do I need authority beyond my coding team to act on it?**

"The AI-native SDLC playbook", a Claude Academy course on the software development lifecycle (SDLC), is written for large enterprises, and especially regulated ones. These are organizations where two things are true at once: the review queue cannot be allowed to build up, and code cannot ship under-reviewed.

On authority, yes, you need reach beyond coding practices. The plays in the course assume that you can change how your organization plans, reviews, tests, and deploys, and not only how it writes code.